**Q: Most of my background lives in Slack threads and Drive. How does the doc-coauthoring skill get at it, and what if nothing is hooked up?**

That depends on which integrations are connected. Anthropic's doc-coauthoring skill, from the anthropics/skills GitHub repository, tells Claude to mention that available integrations, such as Slack, Teams, Google Drive, SharePoint or other MCP servers, can pull in context directly. If none are detected and you are in Claude.ai or the Claude app, Claude is to suggest enabling connectors in your Claude settings, which allow pulling context from messaging apps and document storage. Should you mention a channel or document while integrations aren't available, the skill has Claude explain the lack of access and suggest enabling connectors or pasting the relevant content directly.